`parent_tool_use_id` on an `AssistantMessage`, the Python Agent SDK's dataclass for assistant responses, is typed `str | None` and ties a response to a subagent. For a subagent that Claude started, it holds the ID of the tool call that first started that subagent. For messages from the main session it is `None`.

```python
if isinstance(message, AssistantMessage) and message.parent_tool_use_id is None:
    print("main session:", message.content)
```